# How to have Claude run exploratory tests on a staging application

This procedure sets up a Claude Platform agent that explores a staging build and files what it finds.

**1. Match the tool to the interface.** For a web application, choose the browser use tool, with which Claude navigates, reads and interacts with webpages in your own browser environment. For an installed desktop application, choose the computer use tool, which gives Claude screenshot, mouse and keyboard control of a desktop environment.

**2. Provide the environment.** The Anthropic Python and TypeScript SDKs include browser and computer use toolsets. These classes connect the chosen tool to a browser or desktop, and supplying that browser or desktop is your job. A test machine pointed at staging serves the purpose.

**3. Reach the internal test-data server.** If fixtures are served by an MCP server inside your private network, use MCP tunnels. The connection is outbound-only, so you open no inbound ports.

**4. Steer the run without rewriting the prompt.** Test sessions get long, and the cached prompt prefix is worth keeping. When priorities shift, say to "focus on the checkout pages from now on," add a mid-conversation system message. The top-level system prompt stays the same, and so does the cached prefix ahead of the new message.

**5. Keep temporary notes temporary.** A remark such as "the search service is restarting, so skip it" should lapse quickly. Send it as a turn-scoped system message, a mid-conversation system message that applies only until the next user message. It then stays in the history, rendering nothing and costing no input tokens.